Fatima, a data analyst, charts note-taker usage and finds that every calendar-triggered meeting has a false flag in a column she labelled "staff only". She is about to report that all of those calls included outsiders.

That conclusion would misread the field. In the Compliance API activity feed (`GET /v1/compliance/activities`), the `meeting_assistant_started` activity for the Claude Meetings assistant has a boolean `attested_internal`. It says whether the member's app stated that everyone in the meeting belongs to the organization, either because the member confirmed it or because the app checked the invitation. It is always false for `scheduled` starts (where `start_path` shows the assistant joined from the member's calendar) and for starts the app sent by itself. False on those records says nothing about who attended. For what the calendar invitation said about invitees, Fatima reads `invite_audience`.